# Troubleshooting: the Claude Code test prompt fails behind an LLM gateway

**Context.** You set `ANTHROPIC_BASE_URL` and a developer key in your shell, then ran `claude -p "Reply with one word: connected"`. A healthy run prints a response and leaves a `POST` to the `/v1/messages` path with status `200` in the gateway log. Claude Code appends a query string like `?beta=true`, so filter the log on the path alone. Two credentials can be at fault: the developer key issued by the gateway, and the provider credential the gateway uses upstream.

**Symptom: `Not logged in`**

The gateway log separates three causes:

* The log is empty. The session had no credential and nothing left the machine. Run the exports again in the shell you are testing from.
* The gateway logged a `401` that names `x-api-key`. It expects keys in that header, so switch to `ANTHROPIC_API_KEY`.
* The `401` comes from `api.anthropic.com` or your provider's endpoint. Fix the provider credential stored on the gateway.

**Symptom: `Failed to authenticate. API Error: 401`**

Claude Code did send a credential, and something rejected it. The log tells you where. When the `401` names `api.anthropic.com` or the provider's endpoint, the gateway reached the upstream, so the developer key worked. The gateway's provider credential is wrong or still a placeholder.

**Symptom: no output at all**

A wrong or unreachable base URL makes Claude Code retry the connection with backoff, and several minutes can pass in silence before an error appears. Open the gateway log instead of waiting. If no request has arrived, `ANTHROPIC_BASE_URL` does not point at the gateway.